A high school teacher, Mr. Okafor, spent an afternoon telling Claude how he builds grading rubrics. At the end of the chat Claude handed him a packaged file. He wants the method available next week, when he starts a fresh chat about a different assignment.

That file is a Claude skill, a playbook created through conversation that teaches Claude his workflow. The step he needs is to save the skill file that Claude created so that the skill can work in future chats. In his skills, he can see the skills he has and add or remove them as needed. If he later builds another one for parent newsletters, he can add it there, and when the rubric skill no longer matches his course he can remove it.